**Which client will talk to my server?**

Mei develops a Model Context Protocol (MCP) server for her company's billing system. MCP is the open standard that connects AI tools to outside systems. Before planning next quarter's work, she needs to know which client code and protocol revision her colleagues' Claude Code installs will use when they connect.

The answer depends on the Claude Code version. On v2.1.323 or later, Claude Code connects to MCP servers only through the v2 client runtime. That runtime is built on MCP TypeScript SDK 2.x and supports MCP protocol revision 2026-07-28. Even the compatibility mode, started with `MCP_SDK_GENERATION=v1`, is the v2 runtime using the earlier handshake and weaker sign-in checks. Mei can therefore plan her testing around the v2 runtime for every colleague on v2.1.323 or later.